Farid wrote his team's plugin marketplace directly into a Claude Code settings file, declared inline with `"source": "settings"`. Claude Code now refuses its name for looking like an official Anthropic marketplace. His plan is to remove the marketplace first, then come back to the file and retitle the entry.

That order would lose the definition, because removing a marketplace also deletes its entry from his settings files. To keep an inline marketplace, he renames it before removing the old name. He gives the entry's key under `extraKnownMarketplaces` and its `source.name` one new plain-ASCII name that doesn't look official, and only then runs `claude plugin marketplace remove <old-name>`. That removal also uninstalls the plugins and deletes their data, options, and secrets where it can. Claude Code v2.1.292 or later lists the renaming steps in the error message.